**`$.tool.call` and `$.mcp.call` in Claude Code mods**

`$.tool.call` and `$.mcp.call` are the tool calls that a mod makes on its own in Claude Code. Version 2.1.321 changed them to raise no permission prompt. That remains true under the user's own ask rules, in `dontAsk` runs and in `-p` runs. Two controls are unaffected by the change: deny rules still apply to these calls, and so does organization policy.